A freight broker's quoting service describes its inputs with JSON Schema. One tool says at its root "either a truck shipment or a rail shipment," another points to a shared address definition, and most carry titles. The developer needs to know which will work with a Claude agent.

For Claude Managed Agents (beta), these become custom tools, which the developer's code runs, and each has an `input_schema`. That field accepts the keywords MCP (Model Context Protocol) servers commonly emit, including `additionalProperties` and `title`, so the titled schemas can stay as they are.

Two kinds of construct are rejected. Reference keywords such as `$ref` fail wherever they appear, so the shared address has to be written inline. The combinators `oneOf`, `anyOf`, and `allOf` are rejected at the top level, so the truck-or-rail tool needs a root schema that uses none of them before it is declared.